# Which cancel request fits your platform?

The Dreams API (research preview) runs dreams, which are asynchronous jobs that reorganize a memory store. Canceling a `pending` or `running` dream is always a POST to a path ending in `/v1/dreams/$DREAM_ID/cancel`, but the host and the authentication depend on where you call Claude.

**Calling the Claude API directly.** Use `https://api.anthropic.com/v1/dreams/$DREAM_ID/cancel`. In curl, pass `-X POST`, mark the empty body with `-H 'Content-Length: 0'`, and authenticate with `-H "Authorization: Bearer $ANTHROPIC_API_KEY"`.

**Working on Claude Platform on AWS.** The URL is `https://aws-external-anthropic.$AWS_REGION.api.aws/v1/dreams/$DREAM_ID/cancel`. The request is signed with AWS credentials: curl takes `--aws-sigv4 "aws:amz:$AWS_REGION:aws-external-anthropic"` and `--user "$AWS_ACCESS_KEY_ID:$AWS_SECRET_ACCESS_KEY"`. Two more headers go along, `x-amz-security-token: $AWS_SESSION_TOKEN` and `anthropic-workspace-id: $ANTHROPIC_AWS_WORKSPACE_ID`.

**Working on Google Cloud (Anthropic managed).** The project and workspace are part of the URL:

```
https://claude.googleapis.com/v1/projects/$ANTHROPIC_GOOGLE_CLOUD_PROJECT/locations/global/workspaces/$ANTHROPIC_GOOGLE_CLOUD_WORKSPACE_ID/invoke/v1/dreams/$DREAM_ID/cancel
```

Send `Content-Length: 0`, and take the bearer token from gcloud with `Authorization: Bearer $(gcloud auth application-default print-access-token)`.

**Headers common to all three.** Each of these requests also sends `anthropic-version: 2026-10-21` and `anthropic-beta: dreaming-2026-04-21`. The endpoint defines `anthropic-version` (a string), `anthropic-beta` (an array of beta names) and `anthropic-workspace-id` (a string) as optional headers. Of the three requests described here, only the AWS one sends `anthropic-workspace-id`, and the Google Cloud one names its workspace in the path.